Writing a small Claude Code plugin for herself, a hobbyist developer on a Team plan hooks log output so that she can react to messages. One message never reaches her hook: the line saying that a deny rule stands over her plugin's answer on a tool call.

That is deliberate. The line comes from `sec-default`, the built-in security mod for organizations, which sends it past the user tier, the tier where the plugins a person installs sit. The mod's `ui.log` row covers this.

The reason is a rule of the Claude Code engine: it leaves a hook out of whatever is raised from inside that hook. `sec-default` writes the line during its own `tool.check` hook, the one that guards permission verdicts. A hook of hers that heard the line would run inside that hook, and the engine would leave the guard out of whatever was raised from there.